**Declining the admin prompt while installing Claude on Windows**

A user who can't obtain administrator approval can still get Claude Desktop for Windows by taking the offered option to install it without Cowork. The full install stops in two situations: the administrator prompt is declined, or the elevated install fails. In both, the installer exits after displaying "Administrator access is required to install Claude with full features," a message that comes from Claude Setup (`ClaudeSetup.exe`).